An import prompt started appearing by default in third-party (3P) Claude Desktop deployments with the v18.57950.1 release of 2026-12-08. People saw it when Claude found earlier sessions on their device and the deployment had `claudeAiImport.enabled` on. An administrator who prefers that the prompt stay hidden uses the value `off` for the key `claudeAiImport.bannerBehavior`.